Filling in a project proposal, a developer at a wedding venue group reached the row labeled "Can we get this?" Claude already reaches the group's event calendar through an MCP tunnel in Claude Enterprise. The proposal is to start signing with a certificate authority (CA) that the group creates, and the developer expected a separate eligibility question for that.

The row has a short answer. Using your own certificates has the same availability as MCP tunnels themselves, so the group can use it wherever it can use the tunnel. That applies whether it supplies only the CA or also the server certificate for the tunnel stack's proxy.

The rest of the proposal is practical. The group creates the CA, an Owner (Owner or Primary Owner) adds it in claude.ai, and a second install replaces the running one to change the certificate option.